Silence followed by a dropped connection is not an error report on self-hosted Claude Managed Agents 0.20.0, and the agent may well be working still. A client in that position opens a new connection and lists past events to catch up, first obtaining a fresh token if its single sign-on token has expired. Two rules for event streams explain the drop. One is the close 1 minute after token expiry, added after 0.17.0, which leaves the turn going. The other is the close after 10 eventless minutes, added after 0.16.0, where the turn might not have finished.